# How to Fill In a `.env` File for a Zoom Video SDK App

These steps follow the environment variable reference in the video-sdk skill of the Zoom plugin, a Claude plugin in Anthropic's knowledge-work-plugins repository. They cover the four keys that the reference marks as required or optional, as opposed to those it marks as runtime values.

1. **Copy the app identity.** Go to Zoom Marketplace, open the Video SDK app, and find App Credentials. The key shown there goes into `ZOOM_VIDEO_SDK_KEY`, which is required.
2. **Copy the secret to the server.** App Credentials is also where the value of `ZOOM_VIDEO_SDK_SECRET` is found. This variable is required, is for the server only, and is used to generate the Video SDK token or signature.
3. **Record the token endpoint.** `VIDEO_SDK_TOKEN_ENDPOINT` is required. It holds the URL that your clients call to fetch a short-lived Video SDK token. Its value comes from your own backend deployment config rather than from Zoom Marketplace.
4. **Decide on a base URL.** `VIDEO_SDK_BASE_URL` gives the base URL for your app backend. It is optional, and when you use it you set it to your deployed environment.

With placeholder values, the four entries look like this:

```bash
ZOOM_VIDEO_SDK_KEY="your_video_sdk_key"
# server only
ZOOM_VIDEO_SDK_SECRET="your_video_sdk_secret"
VIDEO_SDK_TOKEN_ENDPOINT="your_token_endpoint_url"
# optional
VIDEO_SDK_BASE_URL="your_backend_base_url"
```

Three of the four are required. The two whose names begin with `ZOOM_VIDEO_SDK_` come from Zoom Marketplace, and the two URLs describe your own deployment.